Legal teams that want a 45-minute look at how Claude supports contract review, research and drafting can watch an on-demand session from Anthropic. The presenter is Robert Mahari, who holds the title Head of Claude for Legal at Anthropic. The webinar is listed under the name "How legal teams can get started with Claude."